Two brothers own an auto repair shop. One has been letting Claude help with the bookkeeping, and the other spots a recategorized transaction and wants to know where it came from and whether it was approved.

The QuickBooks in Claude plugin, which Anthropic launched with Intuit on December 8, 2026, keeps that trail. Actions taken with the plugin are recorded in QuickBooks, and the books stay in QuickBooks. A traceable ID links each change to the conversation behind it, so the user can see what Claude proposed and what was approved. The brother who made the change can follow that ID back to the conversation. Changes are reviewed and approved before they are saved. The user also chooses what to share with Claude and can disconnect the plugin at any time.